For a nonprofit's internal directory, Mireille is building a table with one row per Claude Tag Bundle. She needs an identifier, a label that is never blank, and a warning about any field that might be missing.

Three attributes of each entry in `items`, returned by the `anthropic_beta_claude_tag_bundles` data source of the Anthropic Terraform provider (public beta), cover this. `id` is the Bundle's identifier and starts with `capp_`. `display_name` is the Bundle's name and is always set, so it works as the row label without a fallback. `description` says what the Bundle is for, and it is null when the Bundle has none.

Mireille can key each row on `id`, show `display_name` directly, and check `description` for null before printing it. An identifier in her table that lacks the `capp_` prefix is not a Bundle `id`.